**Minimum browser versions for the WakeLock-based feature**

Chrome 116, Edge 90 and Safari 16.4 are the earliest versions of those browsers on which one WakeLock API feature of Zoom's web meetings works. Firefox, iOS/iPadOS and Android are marked unsupported for it in the feature matrix. The feature is Stay Awake, which belongs to Component View in the Zoom Meeting SDK for Web. These version numbers come from the browser support reference in the Zoom plugin, a partner-built Claude plugin in the anthropics/knowledge-work-plugins repository.